A hand-written `load_secret()` helper sits at the top of a Python tool that drafts setlists for a wedding band. It opens a text file, strips the newline and hands the result to the Claude API client. The helper breaks whenever the drummer runs the tool from a different folder.

The Anthropic Python SDK can find credentials without that helper. A client created with no arguments resolves them from any of three places:

- the `ANTHROPIC_API_KEY` environment variable
- the `ANTHROPIC_AUTH_TOKEN` environment variable
- a profile from the `ant auth login` command

```python
import anthropic

client = anthropic.Anthropic()
```

Each band member sets one of the two variables or runs `ant auth login`, and the same line of code works for all of them. No credential is written in the script, which is the preferred arrangement for local development.